To keep prompts and responses away from the people who triage alerts in Enterprise Frontier Safeguards (beta), Anthropic recommends granting Case bucket access prefix by prefix. Triage staff need to read only the Safety Case files (requests to investigate messages) and the Safety Notices written as files, which on Amazon S3 live in `review-cases/` and `review-notices/`. Reviewers read those two as well, but they also need the message Transcripts, found in `transcripts/flagged/`. Answering a case is a reviewer's job too, and it means writing one response file per case to `review-responses/`.